**Q: Terraform `anthropic_beta_agents`: what fields come back for the glob, grep and read tools?**

Two fields each, and they are identical across the three tools. In the Anthropic Terraform provider (`anthropics/anthropic`, in public beta), the `anthropic_beta_agents` data source returns agents in `items` and describes their built-in tool settings under `items.tools.agent_toolset_20260401.configs`. The `glob`, `grep` and `read` entries there each expose:

- `enabled` (Boolean)
- `permission_policy` (Attributes), the permission policy for tool execution

Both attributes are read-only, so the data source reports their values and you don't set them. For `grep`, the full paths are:

```
items.tools.agent_toolset_20260401.configs.grep.enabled
items.tools.agent_toolset_20260401.configs.grep.permission_policy
```

Replace `grep` with `glob` or `read` to get the paths for the other two tools.